`agentProgressSummaries` is an option that version 0.2.72 added to the Claude Agent SDK for TypeScript. It enables periodic AI-generated progress summaries for running subagents, whether they run in the foreground or in the background. The summaries are emitted on `task_progress` events, in a `summary` field that was new in the same release.